The `thread` request parameter, which turns on message threads (beta) in the Claude Messages API, arrived in Anthropic's SDKs together with the thread helper and the tool runner's `thread` option. A message thread keeps a conversation briefly on the server. The first releases with all three are Java 3.2.0, C# `Anthropic` 13.2.0, Ruby 2.2.0, Python `anthropic` 2.2.0, Go `github.com/anthropics/anthropic-sdk-go/v2` v2.2.0, PHP 1.2.0 and TypeScript `@anthropic-ai/sdk` 1.2.0. Later releases have them too, and earlier ones have none of the three.